Zoom Realtime Media Streams (RTMS) is often paired with a Zoom App SDK frontend in an optional but common architecture described by the partner-built Zoom plugin's `zoom-rtms` skill. The frontend supplies in-client UI and controls. The backend streams its RTMS outputs to that frontend via WebSocket, or alternatively SSE, gRPC, queue workers and similar means. In this split, RTMS handles the media/data plane, and frontend frameworks or Zoom Apps handle presentation and user interactions.